**Q: In the `/explore-data` schema documentation template, where do joins and analyst gotchas go?**

Joins go under Relationships, and gotchas go under Known Issues. The template is part of the `/explore-data` skill in the data analyst plugin of Anthropic's knowledge-work-plugins GitHub repository. After header fields such as Description and Owner, it has four sections.

Key Columns is a table with Column, Type, Description, Example Values and Notes. Relationships lists joins and parent links. Known Issues records data quality issues and gotchas for analysts. Common Query Patterns describes typical use cases for the table. The template's sample Relationships entries include a one-to-many (1:many) link:

```markdown
### Relationships
- Joins to `users` on `user_id`
- Joins to `products` on `product_id`
- Parent of `event_details` (1:many on event_id)
```